**Deleting guides to keep a parks assistant lean**

A city parks department has separate how-to guides for tree pruning, playground inspection, irrigation, turf care and a dozen other jobs. Its developer, building on `claude-haiku-5-5`, has been removing the rarely used ones out of fear that each addition eats working room.

If the guides are packaged as Agent Skills, the pruning is unnecessary. Many Skills can be installed without a context penalty, because a Skill that has not been triggered occupies context only with its name and description. These two fields are Level 1 metadata, the discovery information in the Skill's YAML frontmatter. This level is always loaded: `claude-haiku-5-5` reads it at startup, and it is included in the system prompt at roughly 100 tokens per Skill. The irrigation guide's full instructions stay out of context until a request matches its description.